A customer-managed encryption key (CMEK), such as a Google Cloud KMS key that you create and let Anthropic use, covers a different scope in each Claude product. Claude Enterprise uses it for the entire organization and accepts just one key. Claude Platform divides the setup into two actions: the key is first added under **Encryption keys** in the Claude Console, and it is then attached to a workspace in a step of its own. Neither the Claude Enterprise addition nor the Claude Platform attachment can be undone.